A wealth adviser's client asks how the market's expectations for a warehouse club's quarter compare with an analyst's own view. The table at the top of page 2 in the S&P Global earnings-preview-beta report template (from the plugin in anthropics/financial-services) lays that comparison out. It has four columns: Metric, Consensus, Our Estimate and y/y Change, meaning the year-over-year change. Four rows are standard: Revenue, Diluted EPS, Gross Margin and Operating Income. Gross margin's change is shown in basis points, while the other three use percentages. Below them go 2-3 company-specific KPIs; the template suggests comp sales, eComm growth or membership revenue as examples, any of which could suit a warehouse club. The line beneath the table reads "Source: Kensho, S&P Capital IQ".